Getting a dead camera or microphone working again in a custom Zoom video app starts with the browser permissions, found at Settings → Privacy → Camera/Microphone. Closing any other application that has the device in use is a second remedy, and switching to another browser is a third. These steps are the ones suggested by the Video SDK web reference in the partner-built Zoom plugin, hosted in the `knowledge-work-plugins` repository.